A travel planning bot clears its old messages whenever a reply contains a summary entry. One day the entry arrives empty, the bot clears the history anyway, and the traveler's dates and hotel choices are gone.

The bot uses threshold compaction, a beta Claude Messages API feature (`compact_20260112` edit, header `compact-2026-01-12`) that summarizes older context into a `compaction` block once a token threshold is reached. If no summary gets generated, the block's `content` is `null`:

```json
{
  "type": "compaction",
  "content": null
}
```

The API ignores such a block. Nothing has been compacted, so the original messages must be kept. The bot should check `content` before dropping anything; in the Python SDK the empty value is `None`. It can also stop deleting altogether, since the API removes compacted content itself when a block does carry a summary.